Only the most recent release of the Claude Platform command-line tool meets the requirement for an admin sign-in, meaning one that requests the `org:admin` scope in order to manage a Claude Console organization. To learn whether your installation qualifies, look up the newest release listed at https://github.com/anthropics/anthropic-cli/releases and see whether it matches the version on your machine. The command that reports the local version is:

```bash
ant --version
```